A commercial roofer has a list of property managers to contact and wants to check what will go out under his name, but he has only a few minutes between site visits. The outreach-composer skill in Anthropic's small-business plugin is built around that kind of review. It tells Claude to show the full outreach sequence, meaning the first message and the follow-ups behind it, before anything is queued. The presentation follows the skill's `reference/output_template.md` file.

Message one appears in full. The remaining messages appear only as subject lines, each with the angle that message takes. The skill's reason for the split is that owners want to read the first message closely and skim the shape of the rest. The roofer can therefore study the opener word by word and glance over the follow-ups.